A warehouse operations lead runs a busy team channel and wonders whether an AI helper there can only speak when someone calls it by name. His shift supervisors often forget to ask.

Anthropic's Claude Tag, which brings Claude into chat tools like Slack, does not depend only on being @-mentioned. According to Anthropic's August 28, 2026 article on how its employees use the product, Claude Tag can also follow conversations and decide when to participate. It bases that decision on three things: the context available to it, its memory, and standing instructions it has been given. For the operations lead, the standing instructions are the part he would supply, and Claude weighs them alongside what it can see and what it remembers when judging whether to join a discussion.